**Is there a downside to flipping async tools on for every session? Seems like a free win.**

There is a possible cost. Async tools, which let a Claude Managed Agents (beta) agent continue working during its tool calls, can add both runtime costs and token costs to a session. The way to limit that is a session budget, and the timing is strict: the budget has to be in the same request that creates the session and sets `async_tools` to `{"type": "enabled"}`. A session created without a budget can't be given one later, so watching the spend first and capping it afterward isn't possible for that session. When you choose the amount, remember that it's in cents: "500" means $5.